When compliance scopes such as `read:compliance_activities` are missing during key creation in the Claude parent organization console, or existing keys can't use their compliance scopes, one setting is the thing to check. In centralized management, an Enterprise plan beta at admin.claude.com, it is the Compliance API switch on the API keys page. Its reach is company-wide: it enables or disables the Compliance API for every organization under the parent, and enabling it also turns on compliance event logging in each of them.